A logistics company runs a shipment-tracking agent inside its own data center and assumes that when the agent looks up a carrier's public status page, the request leaves from the company's machines. Their firewall logs show nothing, and the engineer wonders whether the lookups happen at all.

They do happen, just elsewhere. In Claude Managed Agents, the prebuilt toolset `agent_toolset_20260401` includes `web_search` and `web_fetch`, and both run on Anthropic's servers regardless of the environment type. In a `self_hosted` environment your worker supplies and runs the file and bash tools, but the two web tools still execute on Anthropic's side, exactly as they do for a `cloud` environment. To govern which sites they reach, the engineer sets `allowed_domains` or `blocked_domains` on each tool's entry in the toolset's `configs` array.